**Agent state for Claude: JSON or plain text?**

Both, depending on the content. Structured information, such as test results or task status, belongs in JSON or another structured format, because that makes the schema requirements explicit to Claude. General progress and context work well as freeform, unstructured text. A typical split for a long Claude agent task is a `tests.json` file that records each test and its status, alongside a `progress.txt` file with loose notes such as "Fixed authentication token validation" or "Next: investigate user_management test failures (test #2)". There is no need to force those notes into a schema.